`https://api.anthropic.com` is the default address for a Swift app that calls Claude through Apple's Foundation Models framework. It is the default of `baseURL`, which can be set where the model object is created, next to the model `name` and the `auth` credential. The same place takes a `timeout` and, for server-side tools, `serverTools`. That place is the initializer of `ClaudeLanguageModel`, in the beta package Claude for Foundation Models.